Shoppers using a furniture store's chat helper occasionally see a blank reply. The logs show a pattern: the first Claude model refused, the app resent the request to another model with the token from the refusal's `stop_details`, and that second call came back as HTTP 400.

The token is part of fallback credit, a beta Messages API feature (header `fallback-credit-2026-07-01`) that lowers the cost of retrying a refused request on another model. By default, when the `fallback_credit_token` on a retry fails, the API returns a 400 error and no answer. It does not serve the request at the normal price unless asked to.

The retry code therefore needs one of two things. It can catch the 400 and recover with its own logic, or it can send `{"token": token, "mode": "best_effort"}` in place of the token string to get the answer at the normal price.